While scripting infrastructure for a recipe-recommendation app, a developer reasons that registering storage with Anthropic might create the Amazon S3 bucket for her. She drafts a plan that skips bucket creation entirely and expects the Admin API object to be the place where data lands.

The plan mixes up two different things. In customer-owned storage, a feature of Enterprise Frontier Safeguards (EFS, in beta), a workspace's Sealed Safety Data is kept in a bucket in the customer's own cloud account. The Admin API has an object called an External Storage, and that object is Anthropic's record of the bucket. It is not the bucket itself.

Her script therefore deals with two items. The real bucket, with its encryption key and access roles, is created in her company's cloud account. The External Storage is the record on Anthropic's side, and the Admin API is how she registers, checks, and attaches the bucket.